What should the server do, and what should it leave alone? A technical lead at an online electronics shop asks this while reviewing a design for letting agents join customers' shared sessions. The draft gives the backend its own logic for creating sessions.

The Zoom plugin for Claude answers this in its cobrowse-sdk troubleshooting guide. For a Zoom CoBrowse SDK integration, the guide advises keeping server responsibilities narrow: token minting (issuing the role-specific JWTs on the server), optional auditing, and routing. It also advises against inventing "session creation" semantics, because the SDK already owns them. In the guide's account, the customer's start/share action creates the PIN and session, and the agent joins using that information.

The lead removes the custom creation logic from the draft, keeps token minting and routing, and leaves auditing as an optional item.